**Q: I've got two notes for Claude about my room-search tool: it ignores equipment, and the hour is on a 24-hour clock. Where does each one go in the MCP Python SDK?**

They go in different places. A fact about the tool as a whole, like not checking equipment, belongs in the function's docstring, because the MCP Python SDK turns the docstring into the tool's description. A fact about one input, like the 24-hour clock, belongs in that input's type hint, because the inputs and their type hints become the `inputSchema` that Claude reads.

```python
from typing import Annotated
from pydantic import Field

@mcp.tool()
async def find_available_rooms(
    day: date,
    hour: Annotated[
        int, Field(description="Start hour on a 24-hour clock (2 p.m. is 14).")
    ],
    people: int = 1,
) -> dict[str, Any]:
    """Find rooms that are available for one hour and seat enough people.

    It returns each room's ID, name, and seat count but no equipment details.
    """
    ...
```